A silent regression is how a client is lost permanently in finance, according to the team at Kepler, a startup that uses Claude for financial research. To guard against it, the team recommends automated pipelines that compare Claude's output with answers already known to be correct, at every stage, covering both the individual stages on their own and the complete pipeline from end to end. Anthropic's April 30, 2026 article on Kepler gives this practice the name "Invest in evaluation before prompts".